For teams that want an app run in a browser each time a pull request comes in, the Claude marketplace lists a plugin built around that kind of AI-driven quality assurance (QA). A developer can use it to get a test target in place, to look over its findings for a given pull request, and to work out a test plan for a diff that exists only locally. The plugin is called Qlane.